**Decision guide: personal account or work account for Claude's Microsoft 365 connector**

The connector is available on Free, Pro, Max, Ultra, Team, and Enterprise plans. It accepts work or school accounts tied to a Microsoft Entra tenant on every plan, and personal accounts (Outlook.com, Hotmail, Live, MSN and similar) only on Free, Pro, Max, and Ultra. Four questions separate the two paths.

**Who turns on write tools?** For work or school accounts, all write tools require an admin to enable them. For a personal account there is no such admin setting, and the write tools work once the connection is made.

**Do the "Always allow" limits apply?** "Always allow" lets Claude use a tool without asking first, and the connector limits that choice for certain tools on Team and Enterprise plans. Personal accounts are exempt from those limits. They are not exempt from the attachment restriction, attribution, or rate limits, all of which still cover their write tools.

**Which terms apply?** A personal account connection on a Free, Pro, Max, or Ultra plan falls under Anthropic's Consumer Terms of Service and Privacy Policy.

**Is a DPA available?** It is available on Team and Enterprise plans. Since those plans don't show the personal account option, someone on them connects a work or school account.

For either path, Anthropic's certifications are SOC 2 Type II (audited annually) and ISO 27001.